# Reference: when Claude Desktop on 3P asks before a plugin installs or turns on

Claude Desktop on third-party (3P) asks the user whether to continue with a plugin that the organization didn't provide, because such a plugin may run code on the device. Whether the question appears depends on the action, on who provided the plugin, on its contents, and on the app version.

| Situation | Does it ask? |
| - | - |
| User installs, uploads, or turns on a plugin the organization didn't provide | Yes, each time, apart from the exceptions below |
| A session starts | No |
| A plugin updates | No |
| The plugin is already on | No |
| Plugin starts nothing on the device by itself (20.10192.0 or later) | No |
| Claude Desktop can't tell what the plugin starts, for example because it can't read the files first | Yes |
| Uploaded plugin holds only text and nothing that can run code or give Claude a tool (20.3155) | No |
| One of the organization's plugins installs or turns on | No, with one exception |

**What "starts nothing" covers.** An example is a plugin made up solely of remote MCP servers and skills that don't pre-approve tools with `allowed-tools`.

**The exception for organization plugins.** It exists in Claude Desktop 20.10192.0 or later. The page of a plugin from the organization's marketplace may say **Only adds instructions for Claude**. If the files that Claude Desktop then downloads are able to do more than that, such as run code, the app asks before it installs the plugin.